**So an age of 200 is blocked on Anthropic's side, right?**

*My Claude PHP SDK class for structured outputs has this, and I told my team the API guarantees the range:*

```php
#[Constrained(minimum: 0, maximum: 150)]
public int $age;
```

You should correct that claim. The Claude API does not enforce this range, because `minimum` and `maximum` are SDK-validated constraints. Before the request goes out, the PHP SDK removes both from the schema, which leaves `$age` as a plain integer field. The range reaches Claude only as text appended to the field's description.

A check still happens, but in your own code: the SDK validates the response against 0 to 150. An accurate statement for your team is that the SDK checks the range after the response arrives. `multipleOf`, `minLength` and `maxLength` follow the same route.